"My coding assistant runs on a language model. Is there an index of the Claude Platform docs in a form suited to it?" There is. Anthropic provides a documentation index optimized for LLMs, meaning large language models, and it sits at the root of the platform.claude.com domain. The file is called llms.txt, so the full address to give the assistant is https://platform.claude.com/llms.txt.